`.to_json_schema` returns the schema of a class in the Claude API Ruby SDK, and it is needed when building Message Batch requests. The `params` hash of a batch request doesn't take a `BaseTool` or a `BaseModel` class. Pass hashes there, and call `.to_json_schema` on the class to obtain its schema.

```ruby
# MyModel is an application's own BaseModel class
schema = MyModel.to_json_schema
```